**What's the correct way in Python to store Claude's reply in my messages list when the reply includes a tool call?**

Append the whole `response.content` value as the content of an assistant message:

```python
messages.append({
    "role": "assistant",
    "content": response.content
})
```

In this snippet, `response` is what `client.messages.create()` returned from the Claude API, and `messages` is the conversation history that you maintain yourself. Passing `response.content` unchanged keeps both blocks of a tool-using reply: the text block with Claude's human-readable explanation and the tool use block with the tool name and parameters. Keeping both is crucial for maintaining the conversation context in your subsequent API calls, so avoid extracting just the text before you append.